**Q: A new Claude model just shipped. Our advisor pairing still runs fine, so is there a reason to touch the evaluation?**

Yes, rerun it. An advisor pairing, where an executor model runs the loop and consults a stronger model through the beta advisor tool, should be rechecked at every Claude model release.

Releases move two things that the pairing depends on. One is the capability gap, since an advisor can only hand over capability the executor lacks. The other is the price ratio between executor and advisor.

On your own workload, compare the pairing against the same model at lower effort and against the next model down running alone. It stays worthwhile only if it beats the single model's whole curve of score against spend.